**Troubleshooting: MCP completion suggestions ignore an earlier choice**

**Symptom.** A Model Context Protocol (MCP) client on protocol version 2026-07-28 shows suggestions while a user fills in the resource template `travel://flights/{origin}/{destination}`, a URI with two parameters. The user picked `JFK` as the origin, yet the destination suggestions take no account of it.

**Likely cause.** The client's `completion/complete` request sends only the text being typed. For templates with several parameters, clients should also pass the values that are already resolved, in `context.arguments`, so that the server can narrow what it suggests.

**Fix.** Check each part of `params` against this request:

```json
{
  "jsonrpc": "2.0",
  "id": 3,
  "method": "completion/complete",
  "params": {
    "ref": {
      "type": "ref/resource",
      "uri": "travel://flights/{origin}/{destination}"
    },
    "argument": { "name": "destination", "value": "Bar" },
    "context": { "arguments": { "origin": "JFK" } },
    "_meta": {
      "io.modelcontextprotocol/protocolVersion": "2026-07-28",
      "io.modelcontextprotocol/clientInfo": {
        "name": "example-client",
        "version": "1.0.0"
      },
      "io.modelcontextprotocol/clientCapabilities": { "elicitation": {} }
    }
  }
}
```

- The template belongs in `ref.uri`, and `ref.type` is `ref/resource`.
- The parameter in progress belongs in `argument`, with its name and the partial value.
- The settled origin belongs in `context.arguments`.

Given this request, the travel server suggests `BCN` for Barcelona and `BGI` for Barbados, two airports that have flights from JFK.

**If no suggestions appear at all.** Confirm that the server declares the `completions` capability, since suggesting template values is a feature of servers that declare it.

**Related use of the method.** `completion/complete` also serves MCP prompts, the templates that users invoke. For a prompt, it returns an array of suggested values for an argument, which helps the user discover valid argument values.